**Least-privilege question: which actions does the role itself need so scheduled Claude agent runs work on AWS?**

Three actions have to be allowed in the role's permissions:

- `aws-external-anthropic:CreateSession`
- `sts:GetWebIdentityToken`
- `sts:TagGetWebIdentityToken`

On Claude Platform on AWS, each run of a Managed Agents scheduled deployment (beta) creates its session as an IAM role in your own AWS account. That role is the one named in the agent's `execution_identity` field when the agent is created.

These permissions describe what the role may do. They are separate from the role's trust policy, which must let `aws-external-anthropic.amazonaws.com` call `sts:AssumeRole` and `sts:SetSourceIdentity`, and from the `iam:PassRole` permission that the principal setting the role on the agent needs.